Some discovered files say something about a company's surroundings without stating how its brand should sound: product documentation, an industry report, a competitor analysis such as "Competitive Landscape Q3 2024", or a design file that has no explicit brand guidelines in it. Such background material earns a trust weight of 0.3, against a baseline of 1.0 for official brand documentation. In the source ranking used by the Brand Voice plugin's discover-brand skill, built by Tribe AI, this category is labelled CONTEXTUAL.